# Design note: connecting a self-managed GitLab instance to Claude plugin marketplace sync

**Scope.** A Claude Team or Enterprise organization can sync its plugin marketplace, the collection of plugins that owners distribute to members, from gitlab.com or from a self-managed GitLab instance. This note assumes a self-managed instance at `gitlab.example.com`. GitLab support is in beta and covers marketplace sync only. Claude Code cloud sessions don't support GitLab repositories yet, so this connection doesn't enable them.

**Network.** Traffic flows in both directions. Inbound, the hostname must resolve to a public IP address and the instance must accept HTTPS connections from Anthropic's outbound IP addresses. Outbound, the instance must be able to send HTTPS requests to `api.anthropic.com`, because webhook deliveries for automatic sync travel from the instance to that host.

**Certificates.** When a private certificate authority issued the instance's TLS certificate, the CA certificate is needed in PEM form during setup.

**Project visibility.** Any visibility works on a self-managed instance. The rule is stricter on gitlab.com, where the marketplace project must be private or internal.

**Who performs setup.** Adding a GitLab configuration takes the Owner or Primary Owner role. That person clicks "Connect" (or "Add instance" when the organization already has one) and supplies a display name, the hostname, an access token, and the private CA certificate if there is one. Clicking "Add configuration" runs a connection test at once. The configuration's menu offers Test connection for later reruns, which is useful after firewall changes. "Test sync access" with a Project path shows whether the token can read the marketplace project.

**Hostname stability.** A configuration's hostname is fixed once it is added. Should the instance be renamed, the configuration has to be deleted and a new one added.